The ci-review skill of the Claude Security plugin for Claude Code has Claude tell each patch-generator and patch-verifier agent what the GitHub Action job lets it run. The project's documented test command is worth one try. A refused command is not retried in another spelling or tool. No ad-hoc probe is run, such as `python3 -c`, `pip` or a hand-written harness. The agents report what could not run and judge by reading. Claude is to hold its turn through every dispatched agent, because nothing wakes an unattended session that ends its turn.